**Q: I thought every tool call on the Claude API had to go back through the model before the next one could happen. A coworker says that isn't always true anymore. Who's right?**

Your coworker is. What you describe is traditional tool calling, where each tool invocation needs its own round-trip through the model. The Claude API also has Programmatic Tool Calling (PTC). With PTC, Claude writes code, and that code calls your tools programmatically from within the Code Execution environment, so the model does not need a round-trip for each invocation.

The Claude Cookbook tutorial on PTC, published November 24, 2025, compares the two approaches in Python with `claude-sonnet-4-6`, using a mock team expense API that was designed to need multiple invocations and return large results.